# Five models and their thinking budgets, read one model at a time

A fixed thinking budget, called extended thinking, is requested on the Messages API with `thinking.type: "enabled"` and `budget_tokens`. Five Claude models support this legacy feature, and their reach across platforms differs widely.

Claude Haiku 4.5 has the widest reach. No other model has extended thinking available everywhere: on the Claude API, Amazon Bedrock, Amazon Bedrock (bedrock-runtime), Claude Platform on AWS, Claude Models on Google Cloud in its Anthropic managed and Google managed forms, and Microsoft Foundry whether hosted on Azure or on Anthropic.

Claude Mythos Preview has the narrowest reach. Its extended thinking support is listed for the Claude API's Messages API and for no Amazon Bedrock, Claude Platform on AWS, Google Cloud or Microsoft Foundry offering.

Claude Opus 4.5 completes the group of three that the Claude API marks as available, next to Claude Haiku 4.5 and Claude Mythos Preview.

Claude Opus 4.6 and Claude Sonnet 4.6 form the remaining pair. On the Claude API's Messages API, extended thinking is deprecated for both, and adaptive thinking is the recommended alternative.

Microsoft Foundry shows why the model name alone doesn't settle the question, because its two hostings differ. Hosted on Azure, it lists Claude Haiku 4.5 and nothing else. Hosted on Anthropic, it lists four models: Claude Opus 4.5 and Claude Haiku 4.5 as available, and Claude Opus 4.6 and Claude Sonnet 4.6 as deprecated.

Claude 4.7 and later models fall outside the list entirely. They don't support extended thinking, and a request that uses it gets a 400 error.